**Q: A teammate told me Kiro and Cherry Studio fully handle those inline interactive UIs from MCP servers. Can I count on that?**

Count on partial support, not full. The feature is MCP Apps (`io.modelcontextprotocol/ui`), the Model Context Protocol (MCP) extension for interactive HTML interfaces rendered inline in the conversation. The community-maintained MCP Extension Support Matrix marks both host applications, Kiro and Cherry Studio, as partial for MCP Apps.

Cherry Studio has a second partial entry, for Skills over MCP (`io.modelcontextprotocol/skills`), which lets a client discover skills and read their instructions and supporting files. Either extension comes into use only when the client and the server both declare support in the `extensions` field of their capabilities.